A record of each occasion when a person at Anthropic viewed an organization's data is available on Claude Platform, though not for all of that data. Some data in an organization falls outside the coverage, so the list of views should not be read as complete for everything the organization holds. The feature that produces these records, as `anthropic_access` events, is Access Transparency.